A senior account executive at a payroll vendor mentors a few newer colleagues and asks Claude how "her team" did last week. In Common Room, though, she isn't set as the manager of anything.

The manager-report skill in the Common Room plugin, from Anthropic's knowledge-work-plugins repository, finds teams by listing objectType `Persona` filtered on the field `managedBy` equal to the caller's id. For her, that lookup returns nothing, which means she manages no team in Common Room.

Claude does have another clue: the `Me` object carries `personas`, which holds a team. The skill allows falling back to the team in `Me.personas` only if the user says it is theirs. Otherwise Claude asks which team she means. A query for a team she doesn't manage can still be denied, and the skill has Claude say so plainly if that happens.